**When the standard BAA terms don't fit**

Some organizations require negotiated contract terms before they turn on HIPAA readiness for the Claude API. The self-serve option in the Claude Console offers Anthropic's standard Business Associate Agreement (BAA), so these organizations take a different step: they contact the Anthropic sales team. Both the execution of the agreement and the switch to HIPAA readiness are then handled by Anthropic. This arrangement is called a custom BAA.